**Getting the content out of a download response: what are my options?**

*With the Anthropic Java SDK I sometimes need the downloaded file saved at a path and sometimes piped onward. How should each be written?*

Both start from `response.body()` on the binary `HttpResponse` that `client.files().download(params)` returns, opened in a try-with-resources statement. To save the content to a file, use `Files.copy`:

```java
try (HttpResponse response = client.files().download(params)) {
    Files.copy(response.body(), Paths.get(path), StandardCopyOption.REPLACE_EXISTING);
} catch (Exception e) {
    throw new RuntimeException(e);
}
```

To send it to any `OutputStream`, use `transferTo`:

```java
try (HttpResponse response = client.files().download(params)) {
    response.body().transferTo(outputStream);
} catch (Exception e) {
    throw new RuntimeException(e);
}
```

Import `HttpResponse` from `com.anthropic.core.http`. The variables `path` and `outputStream` are your own destinations.